**Reporting a Claude Code issue that spans several sessions**

Some problems show up over multiple sessions, so the current one alone does not tell the whole story. From version 2.1.141, dated May 13, 2026, Claude Code let you attach sessions from the past 7 days or the past 24 hours to a report. The command with this ability was `/feedback`.